At a property management company, leasing agents spend their mornings copying text out of other work tools and pasting it into Claude. They have asked the company's admin whether Claude can do more than work with what they paste, and whether anything exists for searching at the company level.

Connectors are the feature used to extend Claude, and the Help Center explains them in the article "Use connectors to extend Claude." Enterprise search has a separate Help Center article, "Use enterprise search." Claude Academy places both among its admin references for setting up Claude in an organization, in the "Reference" list on the "Set up and govern Claude" page. The admin can read the connectors article for the first request and the enterprise search article for the second, then decide what fits the leasing team.